Adobe for Creativity is a Claude marketplace plugin whose listed uses include making on-brand content. Its listing illustrates this use with the prompt "Make an Instagram story for my boutique sale from the design library." In that example the format is an Instagram story, the occasion is a boutique sale, and the starting point is the design library.